**Skills in Claude Code**

A skill in Claude Code is a reusable prompt written in plain English with no special syntax. The folder name becomes the command, so this file creates `/ship`:

```
.claude/skills/ship/SKILL.md
```

The easiest path is asking Claude to write it. Commands have been merged into skills, and the legacy `.claude/commands/ship.md` path still works. The skill form is preferred because it provides a folder for supporting files such as reference docs, templates and helper scripts.